Tool descriptions and tool definitions of local Model Context Protocol (MCP) servers call for two checks on a personal machine. The first is done by the user, who should skim the tool descriptions of each server in the client's configuration. The second depends on the MCP client, which should re-prompt the user when a tool definition changes. Both items belong to the security checklist for running MCP servers on a laptop or workstation.